Daily buckets, meaning `time_bucket_width` set to `1d` or not set at all, give the longest range available when a Usage and Cost Analytics API request groups by project or project tag: 31 days. The feature is in beta under the header `analytics-usage-cost-2026-08-24`. The 31 days hold only while `group_by[]` has no other dimension, such as `model`. Such a request may list up to 5 project tags in `group_by[]`. A longer range or a sixth tag returns a `400` error.

```
group_by[]=claude_project_id
group_by[]=tags.claude_project[cost_code]
group_by[]=tags.claude_project[team]
```